**"Start a workflow run": the switch-over line**

A workflow run in Claude Managed Agents (beta) handles work with many pieces, such as hundreds of documents, better than a roster of spawned threads does. The research lead's `system` prompt marks the point of change with one sentence: "When there are more questions than a few spawns can cover, start a workflow run that gives each to Web researcher." Here "Web researcher" is the `name` of the low-cost worker agent, whose ID is listed under `workflows` in the lead's `multiagent_20261001` block.